**The shape of a wait call**

A wait call is Claude's request to use the wait tool, which lets it wait for an async tool result in the Claude API on models that support async tools. It arrives like a call to any tool that your application runs. The response has a `stop_reason` of `tool_use` and includes a `tool_use` block:

```json
{ "type": "tool_use", "id": "toolu_02", "name": "wait", "input": { "timeout_seconds": 120 } }
```

The `timeout_seconds` input is optional. Claude sets it to limit this single wait, and the API doesn't act on it.